Common Gotchas is the last of five core questions in the data-context-extractor skill, which belongs to Anthropic's Data Analyst plugin (anthropics/knowledge-work-plugins). Claude is told to ask, "What mistakes do new analysts typically make with this data?" The skill names four things to listen for in the reply: confusing column names, timezone issues, NULL handling quirks, and historical vs current state tables.